**Test plan for a Claude Code Analytics API client**

This plan covers a client that calls `/v1/organizations/usage_report/claude_code` on the Claude API with Admin API credentials. Responses are mocked, so each case names the fixture and the behavior to assert.

| Case | Fixture | Assertion |
| --- | --- | --- |
| Single page | `"has_more": false`, `"next_page": null` | The client makes one request and stops. |
| Several pages | `has_more` is `true` twice, then `false` | Each follow-up sends the previous response's `next_page` as `page`. |
| Opaque cursor | `next_page` is `page_MjAyNS0wNS0xNFQwMDowMDowMFo=` | The token is passed back as received, never decoded or built by hand. |
| Default size | No `limit` configured, 20 records returned | The client still reads `has_more`, since 20 is only the default page size. |
| Size ceiling | Caller asks for 5000 | The client caps `limit` at 1000, the maximum. |
| User actor | `{"type": "user_actor", "email_address": "developer@example.com"}` | The identity is the email address. |
| Key actor | An `api_actor` | The identity comes from `api_key_name`. |

**Schema check.** For every element of `data`, assert the seven dimensions `date`, `actor`, `organization_id`, `customer_type`, `terminal_type`, `subscription_type` and `is_remote`. Then assert the three metric groups by type: `core_metrics` and `tool_actions` are objects, and `model_breakdown` is an array.

**What the client does not need to implement.** Compensation for data that arrives mid-export is handled on the server. The pagination is cursor-based, built for organizations with large user counts: the cursor records the last record's position, and a pagination session keeps a consistent data boundary that prevents gaps and repeats. The test that matters is therefore that the client follows the cursor chain through to `has_more` being `false`.